**How far measured Claude cost findings transfer to your app**

Benchmark measurements help you anticipate the shape of a cost-reduction search on the Claude API. Each one has limits, so re-measure on your own eval.

| Finding | What it supports | What it does not support |
|---|---|---|
| A stronger model at lower effort is frequently the cheapest configuration | Searching model tier and effort together, since fixing the model at default effort and then tuning effort hides this option | Assuming it for your app: it was measured at list prices on ordinary-sized tasks and varies by benchmark |
| Stronger models tend to use fewer tokens on the same task | Expecting that they can win on cost as well as score | A savings figure: the direction is measured, the magnitude is not fixed |
| In one model family, high effort scored below low on single-run screens at 1.7× the tokens | Not relying on effort to raise quality | Calling low effort better: the gap was a tie within the ~±6 noise band |
| Auditing a heavily dated, extended prompt recovered more than ten times the gap that the model upgrade alone closed | Auditing the prompt early | Expecting that multiple everywhere: the same migration's arm with lightly planted cruft measured ~2× |

The search procedure is built around these limits. The staircase walk lays model tiers against effort notches and steps monotonically from the strongest tier's low-effort cell. It tests the stronger-model pattern on your eval instead of presuming it, and none of its pruning depends on quality going up with effort.